**Cheat sheet: error values when ending Claude's request**

*Connector sign-up, Claude sign-in. Which `error` for which case?*

Your authorization server uses two values when it ends the authorization request that Claude sent it:

- `error=access_denied` when the person declines on your permission screen (where they allow a client to access their account), or cancels after your sign-in request to `auth.claude.com` returned `access_denied`.
- `error=server_error` when your sign-in request failed for some other reason and still fails after you offered a retry.

Both redirects use the `redirect_uri` and `state` from Claude's request, not the random `state` you generated for your own sign-in request. Don't send either one if you saved Claude's request more than 30 minutes earlier, because Claude refuses it. Signing in with Claude is in beta.